**Sandbox errors that begin after `claude-science update`**

Suppose you type `claude-science update` on Linux, and afterward `claude-science serve` stops with a `Sandbox unavailable` message because bubblewrap or socat isn't in a system folder. Besides installing those tools or approving your own copy, the old Claude Science desktop app leaves a third option, which is returning to version 0.1.70. That route stops helping when Anthropic requires a newer release, since Claude then gives no replies on 0.1.70 until the app is updated.